**Why is a model greyed out in the picker?**

A researcher at a robotics startup uses Claude Code on the Anthropic API. A friend told her to try Fable. She opens the model picker, finds the entry, and sees that it is dimmed. She wonders whether her installation is broken or whether someone has switched it off.

The command she used is `/model`, and Claude Code 2.1.277 changed how Fable shows up there. On the Anthropic API, Fable always appears in the list. It is greyed out only when the organization's settings disable it.

That single condition answers her question. On 2.1.277 or later, a greyed-out Fable means that her organization's settings have disabled it, so her next step is to ask whoever manages those settings. This rule was stated for the Anthropic API.